Each Monday, a scheduled task in a grocery co-op's Claude Enterprise project drafts a supplier summary. The developer's organization-wide listing of cloud sessions shows none of the runs of this Claude Code task.

For a project in the new projects experience, the unfiltered Compliance API remote session list (`GET /v1/compliance/apps/sessions/remote`) leaves out runs of the project's Claude Code scheduled tasks that have a session of their own. Sending the project's ID in `project_ids[]`, on a request that covers exactly one organization, changes what comes back:

* Scheduled task runs that take place in the project conversation or in a thread are returned.
* Runs with their own session can be returned if they started on or after November 24, 2026.

The second group is possible, not guaranteed. A Claude Code scheduled task run with its own session has a `product_surface` of `null`.